**A coworker told me that if I'm running low on my Claude Enterprise allowance, I'll get a heads-up and can ask for more right inside Claude. Is she right, or do I need to email IT?**

She's right, and no separate email is needed. Claude Enterprise users receive in-app spend notifications at two thresholds, 75% and 95%, and they can request a limit increase directly from their admin without leaving Claude. Anthropic announced this on July 2, 2026. The request goes to the admin, who is the person able to act on it. Admins have their own alerts with different numbers: they are notified at 75% and 90% of an org-level spend limit.